**Q: I've managed paid ads for years, and I heard Anthropic's Small Business plugin has a fixed rule that any campaign over USD 70 per lead gets changed. Is that right?**

No. USD 70 is a sample figure from one illustrative account, whose average cost per lead was USD 54. What the plugin's ad-manager skill models is the habit of saying in advance what would count as a real change rather than reacting to one bad week. After a week at USD 89 per lead, the good response recommends doing nothing yet and adds: "If it stays above USD 70 for three straight weeks, that's real and we act." The test has two parts, a named level and a duration of three straight weeks, so one week above the level does not trigger action.